Giving one color 60-70% of a deck's visual weight, adding 1-2 supporting tones and finishing with one sharp accent is the rule called "Dominance over equality," which forbids weighting all colors the same. The colors themselves should be bold and feel designed for the topic at hand, not generic blue; a palette that would still "work" in an entirely different presentation is too unspecific. Both rules are design instructions for Claude in the pptx skill, Anthropic's PowerPoint skill in the anthropics/skills GitHub repository.